Months after winning money to send clinics out on the road, a grants officer hears that flooding has changed what the area needs. The approved plan still describes the old approach.

Kristy Crabtree of the International Rescue Committee (IRC) used almost this case to explain why data agility is crucial in humanitarian work. Speaking with Anthropic about the IRC's Burkina Faso dashboard pilot with Claude, she said that getting funding for a program takes a lot of advance planning. If the IRC proposes a mobile outreach program, it will carry out a mobile outreach program even if things change on the ground. The team might learn in real time that a community-based model for providing services would be more effective, because of a flood or drought that no one could have planned for, and she said it can then be difficult to pivot.